An agent that thinks across tool calls is a Claude API application in which Claude reasons between its calls to tools and keeps that reasoning from one turn to the next. With adaptive thinking, reasoning appears after a tool result when the result calls for it, on every model that has adaptive thinking. With deprecated extended thinking, it appears there only with a beta. The application sends each `thinking` and `redacted_thinking` block back in its original order with tool results, or the tool runner does so for it.